**How do I get out of admin mode in the `ant` CLI?**

*New to this. I logged in under a profile called `admin` with the `org:admin` scope to use Anthropic's Admin API. I'm done now, so how do I put things back?*

Remove the token from your shell, then reactivate your earlier profile. That is the one `ant profile list` showed with a `*` before the admin login:

```bash
unset ANTHROPIC_AUTH_TOKEN
ant profile activate <previous-profile>
```

If nothing was marked, or `admin` itself was, activate some other profile. When you have no other profile at all, log out completely:

```bash
env -u ANTHROPIC_BASE_URL ant auth logout --all
```

Be aware that this last command deletes every profile and credential. If you unset `ANTHROPIC_BASE_URL` for the admin session, restore it afterwards or close the shell.